**I'm guessing the overview page that `launch-your-agent` makes isn't meant to replace the Console for watching my agent live. Is that right?**

Yes. The CLAUDE.md of the anthropics/launch-your-agent repository leaves live observability to the Console, so that is still where you watch a Claude Managed Agents agent as it runs. The overview page, which this Claude Code skill generates for the agent it helps a founder build, only describes that agent. It is also meant to stay skimmable, so two kinds of text are kept off it: never-dos, and prose about the audience.